**Q: Since Claude Code's `/ship` only listens to certain comment authors, it's safe to add any review bot I like, correct?**

That overstates the protection. Filtering by author isn't a security boundary. During a watch, meaning Claude's ongoing work on your pull request after `/ship` or `/steward`, comments can lead Claude to run commands and push, and it does so with your sign-ins. Add only reviewers and bots that you trust, for example when you type `/steward +my-lint-bot`.

Push access isn't the dividing line on every host either. On Bitbucket and Azure DevOps, Claude can act on comments from default and required reviewers even when those people have no push access.